Recovering from a malformed value in a Claude Code plugin's `.local.md` settings file, rather than aborting, takes a check, a warning and a reset. An `enabled` value other than `true` or `false` goes back to `ENABLED=true`, and a `max_size` that fails the regex `^[0-9]+$` goes back to `MAX_SIZE=1000000`. A message such as "Invalid max_size, using default" is sent to stderr with `>&2`. Anthropic's plugin-settings skill shows this error recovery in the complete example of its parsing-techniques reference.